"What If the Detective Built This" is a plugin listed in the Claude marketplace on claude.com, and its listing credits an author named Lex. The listing states its aim plainly: find out what actually happened before anyone acts. The plugin bundles one skill, what-if-the-detective-built-this, which handles the investigation of suspicious results, and the marketplace page offers an "Add to Claude" option for it.